**Citations in the Claude API**

Citations are a Claude API feature that attaches evidence to Claude's answers about documents you send. Each citation holds a quote from the document and the location of that quote within it. Suppose an online appliance store sends its returns policy along with every customer question. Claude replies "You can return an opened blender within 15 days," and the citation supplies the policy's own sentence: "Opened blenders can be returned within 15 days." The feature suits any app whose readers need to see where an answer comes from and verify it themselves.